A platform engineer at an insurer handles two very different workloads, quick sorting of incoming items and dense claims files, and asks whether one model has to do both. DXC Technology decided that it does not. Anthropic's case study on DXC says that not every decision needs the same model, and that Assure, DXC's orchestration platform for insurance, routes work across model tiers. Simple triage runs on lighter tiers. A hundred-page claim gets routed to a frontier model, and DXC reserves frontier models for files of that kind. The long files are the demanding case: commercial claims files can run hundreds of pages, and holding context across them was one of the things DXC tested when it chose Claude.